**A duplicate, wrong, or stuck payment after a Claude Duet purchase**

A payment that was taken twice, shows the wrong amount, isn't recognized, or leaves an authorization pending after the purchase failed is a wallet matter. So is trouble with approving a purchase, with a payment method, or with the wallet account. For purchases that Claude Duet (the US research preview for Pro and Max plans) pays through Stripe's Link wallet, all of these go to Link Support at https://support.link.com/topics/link-agent-wallet.